Turning an inline visual into an artifact is how a user reopens its interactive version later or shares it. The user asks Claude to do the conversion. An inline visual is a diagram, chart or tool that Claude builds within a chat answer, the lighter version of Artifacts, and the conversion turns that whiteboard-style drawing into a document. Inline visuals are in beta on all plans, on claude.ai web and the desktop apps, and not yet on mobile.